# How to create a custom role on a Claude Enterprise plan

A custom role defines which features and admin areas members of a Claude Enterprise organization can use. Owners, Primary Owners, and custom roles with the Identity & Access permission set to "Can manage" can create one. It affects only members whose role is set to "Custom."

1. Go to **Organization settings > Roles** and click "Add role."
2. Enter a name, such as "Developer," "Standard Access," or "Restricted."
3. Select the groups to assign. A custom role attaches to groups and can't be assigned directly to an individual member.
4. Turn each capability on or off. Capabilities are features such as chat, Claude Code, and web search. You can instead choose "All capabilities" or "All generally available."
5. Configure permissions, which open administrative areas such as billing or identity. For each admin setting, pick No access, Can view, or Can manage.
6. Configure connectors, the services your organization has added, such as Slack or Google Drive. Apply Always allow, Always ask (previously called Needs approval), or Blocked to all connectors, or customize the choice per connector or per connector tool.
7. Configure models by selecting the ones this role can use. Three settings are optional: a maximum effort level per model, a default model, and a default effort level.
8. Click "Save role."

## Assigning groups later

To attach groups to a role that already exists, click the role in **Organization settings > Roles**, select one or more groups in the groups selector, and click "Save role." The assignment can also be made from the other side, while you create or edit a group in **Organization settings > Groups**.